Before contacting Anthropic support about a Claude API call that came back with an error status, collect the ID of that request. The Anthropic Go SDK offers it in two places. One is the error text: for an error status, `err.Error()` includes the status code along with any request ID. The other is a field copied from the response headers, which code reads after matching the error as `*anthropic.Error`: `apierr.RequestID`.

```go
if err != nil {
	fmt.Println(err.Error())
	var apierr *anthropic.Error
	if errors.As(err, &apierr) {
		fmt.Println("for support:", apierr.RequestID)
	}
}
```